**Grouped questions and recommendations in Claude Tag**

When Claude Tag runs ongoing work, the limit becomes the attention of the person directing it. Two requests to Claude follow from that limit. The first is to group its questions. The second is to bring each decision together with what it recommends. For example, a launch owner can tell Claude to bring scope, timeline and trade-off questions grouped twice a week.